`session.usage` replaces polling as a way to follow the totals of a Claude Managed Agents (beta) session. The event can be read live on the session stream or later in the event history. Two situations trigger it: the session is about to go idle, whatever the stop reason, or a thread pauses at a session budget (the session's spending cap). No timer is involved, so it doesn't arrive at fixed intervals.